Claude Code's Chrome integration, which uses the Claude in Chrome extension for browser automation, isn't supported through third-party providers like Amazon Bedrock, Google Cloud's Agent Platform, or Microsoft Foundry. A person who accesses Claude exclusively through one of these providers needs a separate claude.ai account to use it. The integration requires a direct Anthropic plan (Pro, Max, Ultra, Team, or Enterprise) and a `/login` sign-in.